**The "Admin Console" badge on Claude Desktop on 3P keys**

The "Admin Console" badge marks a managed-configuration key of Claude Desktop on 3P (third-party) that also works with Admin Console deployments. It adds to the standard ways of delivering a key. Unless a label in the key's own entry says otherwise, every key can be set in an MDM profile, set in the local configuration file, or returned from a bootstrap server. For example, `inferenceModels` carries the badge, while `modelCatalogUrl` does not.